A middle school teacher writes a question around a table of total amounts paid: 45, 70, 95, 120. One wrong option reads "the total paid does not increase by the same amount every time". It sounds like a believable student error, so she nearly keeps it.

This is the worked failure in Anthropic's k12-check-for-understanding skill, illustrating Gate B, the test that each distractor (intended wrong choice) is produced by the error it targets. The first differences of those totals, meaning the gaps between consecutive values, are 25, 25, 25. They are constant, so the distractor is false about the table. A student applying the additive test reads constant differences and picks a different choice.

The skill draws a point about method from this example: "Writing the differences down surfaces this; reading the distractor and nodding does not."